After several weekends of work, a retired librarian has finished a reading-list assistant built with Claude and would like other people to see it and comment. Her first thought is to post it on the GitHub repository whose examples she learned from.

The Issue & Contribution Guidelines for that repository, Claude Cookbooks (anthropics/claude-cookbooks), suggest two other venues. They say the best places to showcase a project built with Claude are the **#share-your-project** channel on Anthropic's Discord, reached at anthropic.com/discord, and the r/ClaudeAI community on Reddit, at reddit.com/r/ClaudeAI. The guidelines describe these communities as great for getting feedback, connecting with other developers and showcasing work, which matches what she is after.